**Q: My plan for feature detection: send `resumption` to every model, catch the error, and fall back. Good enough?**

No, because there's no rejection to catch. On the Claude API, Resumable Messages (beta header `resumption-2026-10-08`) is supported by Claude Opus 4.8 and by Claude 5 and later models. An earlier model still accepts a request that sets `"resumption": {"type": "enabled"}`.

What differs is where the turn can pause. An earlier model can pause only directly after a server tool call or a server tool result. A request that uses no server tools gives it no such point, so a long text answer that hits `max_tokens` comes back without a resumption token. Decide by model name in your own code, and check each response for an `available` token in `stop_details.resumption`.